**Q: I'm new to Zoom development. Is there an example somewhere from Anthropic showing how to test a user's network connection to Zoom?**

Yes. Anthropic's knowledge-work-plugins repository on GitHub contains a Zoom plugin under `partner-built/zoom-plugin`, a Claude plugin for planning, building and debugging Zoom integrations. Its probe-sdk skill includes an example called the Comprehensive Network Diagnostic Pattern. The example is written in JavaScript and shows how to run a network diagnostic with the Zoom Probe SDK, published as the package `@zoom/probesdk`. It begins by importing the `Prober` class and creating an instance:

```javascript
import { Prober } from "@zoom/probesdk";

const prober = new Prober();
```

The rest of the example calls methods on that `prober` object to start, stop and clean up the diagnostic.